After a Workspace is created successfully through the Claude API, the response status is 200 and the body describes the new Workspace. Its identifier is in `id`, with a value like `wrkspc_01AbCdEfGhJkLmNpQrStUvWx`. Timestamps are in `created_at` and `archived_at`, the latter `null` when the Workspace isn't archived. The body also holds `name`, `display_color`, `tags`, `data_residency`, `compartment_id`, `external_key_id` and `user_profile_id`. This return value of the beta Create Workspace endpoint is the Workspace object, whose `type` is always `"workspace"`.